History fetched during a Claude Managed Agents (beta) reconnect lists calls, and a listed call is not automatically work to do. The client applies two tests before starting one. Does the call already have a result? Does the client's own record show that it started the call earlier? A yes to either means the call must not be started. The calls that pass both tests are run and answered. Sessions that use async tools have separate reconnection guidance.